A freight-forwarding firm's document parser is getting its first outside engineer, and the lead developer wants a Slack command that brings newcomers into the Claude Console organization and replies with the deadline for joining.

The Admin API's invite call fits. In the Python SDK, `client.organization.invites.create` needs an `email` and an organization `role`, for example `developer`, which allows playground use and API key management.

```python
import anthropic

client = anthropic.Anthropic()

invite = client.organization.invites.create(email="user@example.com", role="developer")
print(invite.status, invite.expires_at)
```

The returned invite's `status` and `expires_at` supply the Slack reply.

Credentials need care here. Inviting counts as a sensitive action, and by default a Claude Console organization accepts only an access token with the `org:admin` scope for it, not an Admin API key. He puts the token in `ANTHROPIC_AUTH_TOKEN` and unsets `ANTHROPIC_API_KEY`, which the SDK would otherwise send.